When several agents in a multiagent Claude Managed Agents session define a fetch size cap or a search location, the nearest definition wins. An agent that sets the value uses its own. Without one, the value comes from the agent that called it, and failing that from the coordinator. For instance, a roster agent with a cap of 50000 keeps 50000 whatever the coordinator specifies. Entries of `{"type": "self"}` in the coordinator's roster of callable agents take after the coordinator. This fallback order covers `user_location` on `web_search` and `max_content_tokens` on `web_fetch`.